**We use the `output-300k-2026-03-24` header in our Claude Opus 4.6 batch jobs. Which other Claude models can we point those jobs at and keep the long outputs?**

The `output-300k-2026-03-24` beta header lifts the output limit to 300k tokens on the Message Batches API for nine models. Five are Opus models: Claude Opus 4.6, Claude Opus 4.7, Claude Opus 4.8, Claude Opus 5, and Claude Opus 5.5. Three are Sonnet models: Claude Sonnet 4.6, Claude Sonnet 5, and Claude Sonnet 5.5. Claude Haiku 5.5 completes the set. Claude Opus 5.6, the recommended migration target for Claude Opus 4.6, is not among those nine, and neither are Claude Sonnet 5.6 or Claude Fable 5.2. The higher limit applies to batches, not to the synchronous Messages API.